After several good runs on one GPU machine, a platform engineer wants to spread binder design work across the company's cluster.

Binder Gauntlet, the Claude Code skill in Anthropic's `anthropics/life-sciences` repository, calls this Route B. Each GPU step is submitted as a batch job to a Kubernetes or Slurm cluster. Claude Code runs wherever `kubectl` or `sbatch` runs. It writes and submits one job per tool per batch, reads the logs and result tables, and decides what to run next. The brief and the checks stay the same.

`cluster/README.md` describes what the cluster needs, gives an example Job manifest and lists the session's rules. The guide warns that the route is documented but has not yet been run on a customer's own cluster. It advises moving only after Route A, the single-machine setup, has proven `TOOLS.md`, the file telling Claude how to call each tool.